# Choosing a Review runs option in Claude Code Review

Claude Code Review decides when to review a GitHub repository's pull requests from that repository's **Review runs** setting, which an Owner or Claude Ship admin of the Claude organization controls. Reviews that run more often cost more in total, so the choice affects spend as well as coverage.

**Choose Once after PR creation if an automatic review at the start is enough.** A review runs when a pull request is opened, reopened, or marked ready for review.

**Choose After every push if pull requests keep changing and you want reviews to follow them.** A review runs on pushes to the pull request branch. It catches new issues as the work evolves and auto-resolves threads when the flagged issues are fixed. This option runs the most reviews.

**Choose Manual (@claude review) if people should decide which pull requests get reviewed.** A review runs on request, through one of two comments:

```
@claude review
```

```
@claude review always
```

The first comment requests a review. The second also subscribes that pull request to reviews on subsequent pushes. Manual suits a high-traffic repository where only specific pull requests should be opted in, and it suits teams that want reviewing to begin only once a pull request is ready.

## Exceptions to keep in mind

- Automatic reviews skip draft pull requests and pull requests from forks. None of the three options changes that.
- A repository that has a Claude Approvals policy file doesn't depend on **Review runs** alone. Reviews can start there that the setting wouldn't start, and automatic reviews can stop.